The escalation brief template in the customer-escalation skill of Anthropic's customer-support plugin begins with a header block giving a one-line summary, the severity, the target team, the reporter and the date:

```
## ESCALATION: [One-line summary]

**Severity:** [Critical / High / Medium]
**Target team:** [Engineering / Product / Security / Leadership]
**Reported by:** [Your name/team]
**Date:** [Today's date]
```

Below it come seven headings: Impact, Issue Description (3-5 sentences), What's Been Tried, Reproduction Steps, Customer Communication, What's Needed, and Supporting Context.